# Three ways to find out what is going on in the Claude Desktop Code tab

A session in the Code tab of Claude Desktop is one conversation with its own chat history. Three features answer questions about ongoing work, and they differ in scope.

The **side chat** concerns the current conversation. It is the place to understand a piece of code, check an assumption, or explore an idea without derailing the session. It reads the whole main thread up to the point where you open it, and what Claude answers there is not added to the main conversation automatically. Type `/btw` in the prompt box to open one, or use **Ctrl+;** on Windows and **Cmd+;** on macOS. Local, SSH, WSL, and cloud sessions all support it.

The **Background tasks** pane concerns what is running inside the current session, namely subagents, background shell commands, and dynamic workflows. You can open it once the session has background work. Each entry can be clicked to view its output in the subagent pane or to stop it.

For other sessions, use the sidebar or ask Claude to check on them. Claude's view here is narrower than the side chat's reach: it covers only the sessions that the desktop app runs itself, which are local, SSH, and WSL sessions in the Code tab. Cloud sessions are excluded, as are sessions started from the terminal CLI or the VS Code extension, even in worktrees of the same project. Terminal sessions can be reached through cross-session messaging, a separate feature that lets Claude message your other Claude Code sessions.